Four buttons are sketched on the admin screen of a grant-writing platform for nonprofits: show all the setups its agents run in, open one, freeze one, remove one. The developer needs the Java call behind each.

Those setups are environments in Claude Managed Agents, and the Anthropic Java SDK manages them through the beta namespace `client.beta().environments()`. `list()` takes no arguments. `retrieve`, `archive` and `delete` each take the environment ID.

```java
var environments = client.beta().environments().list();               // show all
var env = client.beta().environments().retrieve(environment.id());    // open one
client.beta().environments().archive(environment.id());               // freeze
client.beta().environments().delete(environment.id());                // remove
```

Two of the buttons deserve a label explaining their conditions. `archive` leaves the environment read-only, and existing sessions (agent runs created with that environment's ID) continue. `delete` applies only if no sessions reference the environment.